Before a brochure goes to print, Gustavo, who runs a bike shop, wants the PDF proof to show that he has checked it. He would also like his shop's emblem and his initials on the last page.

Stamps and images, two annotation groups in the `/pdf-viewer:annotate` command, cover this. The command is part of the PDF Viewer plugin in Anthropic's anthropics/knowledge-work-plugins repository. A stamp can carry any label; the examples listed are APPROVED, DRAFT, CONFIDENTIAL and REVIEWED, and Gustavo may pick REVIEWED or wording of his own. Image annotations can be signatures, initials or logos. For these, the command points to `/pdf-viewer:sign`, the plugin's command for placing a signature or initials image on the page. Gustavo's emblem counts as a logo, so it and his initials are both image annotations.